**Eval, dollars-per-task logging and the configuration sweep**

The eval, dollars-per-task logging and the configuration sweep are the ongoing practices that the Claude Cookbook guide "Cost Optimization on the Claude API" recommends. The eval measures pass rate. Dollars-per-task logging rolls usage up into the cost of each completed task. The sweep runs candidate configurations against the eval so that cost and quality can be compared. The guide advises keeping the first two in the loop and rerunning the sweep whenever the workload, the available models or the eval set changes.